**Layout of a prompt-and-preview script in Python**

Three steps nest inside one another when a Python program prompts a Claude Managed Agents (beta) session and watches the answer form. The outer `with` opens the preview-enabled stream, the prompt goes out from within that block, and a `for` loop routes each event through a `match` on `event.type`. Deltas reach only a connection that opted in and is open. The prompt is a `user.message` passed to `client.beta.sessions.events.send`:

```python
with client.beta.sessions.events.stream(
    session.id, event_deltas=["agent.message"]
) as stream:
    client.beta.sessions.events.send(
        session.id,
        events=[
            {
                "type": "user.message",
                "content": [{"type": "text", "text": "Summarize the test failures."}],
            },
        ],
    )
    for event in stream:
        match event.type:
            case "event_start":
                print(event.event.id)
            case "session.status_idle":
                break
```